Removing entries from a tool list looks like a way to tighten a session, yet in the Claude Managed Agents beta it can do the opposite. Picture a session whose toolset has web search and web fetch disabled. A shorter list that names the toolset but omits its settings brings both web tools back and resets the policy to `always_allow`. The cause is full replacement in `sessions.update()`, and the remedy is resending the toolset's `default_config` and `configs` together with each custom tool's `permission_policy`. Such an update is accepted only while the session is `idle`.